An operations manager supports eight advisors and has noticed that their meeting briefings arrive with the same headings and labels. He wants to know where that layout is defined.

For the `/pre-meeting` skill in Anthropic's Claude for Financial Advisors plugin, the layout lives in one file inside the skill's folder:

```
templates/pre-meeting-template.md
```

The skill tells Claude to read this file before writing the client review prep doc, because the file is the document skeleton. Claude is to keep the template's section headings and line labels as written, and then fill in the content beneath them. The manager can open that Markdown file to see the headings and labels that the prep docs are built on.